**Should I hand-write a header to switch on the MCP connector?**

*Old habit from other SDKs: I add feature headers in my HTTP transport. For Claude's MCP connector in Go, what string goes in there?*

The Anthropic Go SDK handles this in the request params. The MCP connector is a beta, and you opt in by placing the constant `anthropic.AnthropicBetaMCPClient2025_11_20` in the `Betas` slice of `anthropic.BetaMessageNewParams`. The call itself is `client.Beta.Messages.New`.

```go
response, err := client.Beta.Messages.New(ctx, anthropic.BetaMessageNewParams{
    Model:     "claude-opus-5-6",
    MaxTokens: 16000,
    Betas:     []anthropic.AnthropicBeta{anthropic.AnthropicBetaMCPClient2025_11_20},
    // MCPServers, Tools, Messages
})
```

The constant enables the feature, but the request still needs a server in `MCPServers` and a `BetaMCPToolsetParam` in `Tools` naming that same server.